**Q: Which SQL does data-context-extractor suggest for looking around a BigQuery or Snowflake warehouse?**

The data-context-extractor skill, which belongs to the Data Analyst plugin in Anthropic's anthropics/knowledge-work-plugins repository, gives two sample exploration queries for each of those dialects, for use while Claude explores the schema in Bootstrap Mode, the mode that creates a new skill. BigQuery is explored with `SELECT` queries on `INFORMATION_SCHEMA`, one listing datasets and one listing the tables in a dataset. Snowflake uses `SHOW` commands, one for schemas and one for tables.

```sql
-- BigQuery: List datasets
SELECT schema_name FROM INFORMATION_SCHEMA.SCHEMATA

-- BigQuery: List tables in a dataset
SELECT table_name FROM `project.dataset.INFORMATION_SCHEMA.TABLES`

-- Snowflake: List schemas
SHOW SCHEMAS IN DATABASE my_database

-- Snowflake: List tables
SHOW TABLES IN SCHEMA my_schema
```